The Zoom Tasks API inventory in the partner-built Zoom plugin, from Anthropic's knowledge-work-plugins GitHub repository, covers 14 endpoint operations. They are spread over 8 path templates, meaning URL patterns such as `/tasks/items/{taskId}`, and sorted under 4 tags, the labels that group related operations. Assignee has 3 operations, Collaborator has 3, Comment has 3, and Tasks has 5.